A records manager at a property management firm receives an email from a former tenant asking that all their data be erased. When she looks up the account, she sees that the legal team has already ordered those records preserved for a lawsuit.

She is facing a deletion request combined with a litigation hold on the same individual's data. The dsar-response skill in the privacy-legal plugin of Anthropic's claude-for-legal repository, which guides responses to Data Subject Access Requests and deletion requests, treats this pairing as a conflict. Its wording is "deletion request + lit hold = conflict, lawyer decides."

A litigation hold is one of the skill's escalation triggers, and the skill routes a triggered request before proceeding. The choice between deleting and retaining belongs to a lawyer, so the request goes to whoever the escalation table in the plugin's CLAUDE.md names.